The `--scope` flag of `ant auth login`, in Anthropic's `ant` command-line tool for the Claude API, requests the set of OAuth scopes for a profile at login time. A profile is a named set of saved credentials and configuration, and the requested scope set persists on it. `scope` is also one of the config keys that `ant profile set` can edit. As with other config edits, a changed `scope` value takes effect only after a fresh `ant auth login` under that profile.